A support engineer for a recruiting platform has three customer tickets about Zoom connections that used to work, each with a different error number. The Zoom plugin's zoom-oauth skill separates them. Error 4711, "Refresh token invalid," means the token's scopes (its granted permissions) don't match the client's scopes. Error 4735, "Owner of token does not exist," means the user was removed from the account, and the solution is to re-authorize. Error 4741, "Token has been revoked," is fixed by using the most recent token from the latest authorization. The engineer can route the tickets accordingly: a scope comparison for the first, a new authorization for the second, and a check on which token is being sent for the third. The complete list is in `references/oauth-errors.md`.